Why change is worth it, and how a company differs from each named competitor, are questions that brand guidelines from Tribe AI's Brand Voice plugin for Claude Cowork answer under competitive positioning. Next to that positioning the guidelines carry key message pillars and a single-sentence primary value proposition, with the variant wordings observed and the document behind each. The plugin's guideline template groups these three elements as the Messaging Framework.